No single path layout applies to every SPIFFE ID, since each operator chooses one. VM and bare-metal workloads commonly use `spiffe://<trust-domain>/host/<hostname>/<service>`. Deployments relying on the default of spire-controller-manager's `ClusterSPIFFEID` resource get `spiffe://<trust-domain>/ns/<namespace>/sa/<service-account>`. Whichever layout the registration entries use, a Workload Identity Federation rule granting Claude API access should mirror it in the `subject_prefix` matcher.